**Pointing Claude Desktop on 3P at Claude models on Google Cloud**

To use Claude models on Google Cloud's Agent Platform, Claude Desktop on 3P needs a provider, credentials and one model or more. The provider is chosen as **Vertex AI** (the platform's former name) in the **Inference provider** field of the **Connection** section. Credentials go in the card titled **Vertex AI credentials**. Each model is an entry in **Model list**, under **Models**, written as its publisher model ID, such as `claude-sonnet-5`. An administrator does all of this on an evaluation device, in the window reached through **Developer > Configure Third-Party Inference…**.